The old Secret name recorded from `certificates.caSecret` is what lets a Helm install of a Claude Enterprise MCP tunnel return to its previous self-supplied certificate authority (CA). That CA must be active with more than 90 days left. Set the value back, rerun setup, and repeat the check with the old `ca.crt`. On Docker Compose, redo the issue and check steps with the old CA's files, including the copy to each added host. Finish before anyone revokes the new CA, leave the old one unrevoked, then revoke the unused certificate. Helm also needs the new Secret deleted.